**Code review: a script that provisions an encrypted workspace**

The change under review sets up a workspace through the Admin API in Python (`client.beta.organization`, in SDK releases from August 26, 2026 on). It uses a customer-managed encryption key (CMEK), which the API calls an external key.

```python
client.beta.organization.invites.create(email="user@example.com", role="developer")

ws = client.beta.organization.workspaces.create(name="Production")
client.beta.organization.workspaces.members.add(
    ws.id, user_id="user_...", workspace_role="workspace_developer"
)

key = client.beta.organization.external_keys.create(
    display_name="prod-key", geo="us",
    provider_config={"type": "aws", "kms_arn": "arn:aws:kms:..."},
)
client.beta.organization.workspaces.update(ws.id, external_key_id=key.id)
```

**Invite: approved.** An invitation to the organization takes an `email` and a `role`, and both are present.

**Workspace and member: approved.** `workspaces.create` returns an object whose `id` is passed straight to `workspaces.members.add`. That call identifies the person by `user_id`, not by email, and names the role with `workspace_role`.

**Key setup: change requested.** CMEK setup has three steps in order: register, validate, attach. The script registers the key and attaches it but skips the middle step. Insert the validation before the workspace update:

```python
client.beta.organization.external_keys.validate(key.id)
client.beta.organization.workspaces.update(ws.id, external_key_id=key.id)
```

The attach step itself is correct. It is an update to the workspace, with the key's ID supplied as `external_key_id`.

**One question for the author.** Does this script target Claude Platform on AWS? That platform has no validate step, and the client differs there, so the fix above does not apply to it and the script cannot simply be reused as written.